The task-tracking tools in Claude Code, meaning the four Task tools (`TaskCreate`, `TaskGet`, `TaskUpdate`, `TaskList`) and `TodoWrite`, are off by default on models later than Opus 4.7, Sonnet 4.6, and Haiku 4.5. There are two reasons. On those later models, Claude keeps track of multi-step work without a written checklist. In addition, the tools' definitions and reminders take up context. Background sessions and cloud sessions still get the tools by default on any model, and elsewhere you can opt in.